**Multiple firewalls. What does PanOS MCP recommend?**

Use the CLI mode. The Claude marketplace listing for PanOS MCP, the plugin that controls Palo Alto Networks PA-Series firewalls and Panorama with AI, says that multi-firewall setups should use its CLI (command-line interface) mode. For details it points to the GitHub repository at github.com/apius-tech/Palo-MCP. That repository is the place the listing sends anyone who manages more than one firewall and wants to set up CLI mode.